HIPAA eligibility doesn't extend to the part of the Claude API that creates records for your end customers. Before you copy details from your own customer data into such a record, whether into `metadata` or any other field, make sure that none of it is protected health information (PHI). The service under this restriction is the user profiles API, where `POST /v1/user_profiles` creates each record.